**Does my React Native app sign its own token before joining a Zoom Video SDK session?**

Not in the flow that the Zoom plugin for Claude describes. In the React Native Video Sessions use case of that partner-built plugin, found in Anthropic's `knowledge-work-plugins` repository, signing is the backend's job. The backend signs the Video SDK JWT (JSON Web Token), and that token is short-lived. The mobile app's part comes afterward: it initializes the SDK provider and listeners, and then it joins the session with a tokenized config. The plugin words the first step as "Backend signs short-lived Video SDK JWT."